**Our client is furious and wants to demand everything possible in the letter. Why would the ip-legal cease-desist skill hold back?**

Because overreaching can hurt the client later. The cease-desist skill in the ip-legal plugin of Anthropic's claude-for-legal repository requires the demand in a cease-and-desist letter to be proportionate to the harm. Its stated reason is that "an overbroad demand is evidence of bad faith if the matter is ever litigated." When the skill asks which remedies the client wants, such as stopping the use, damages or destroying inventory, it directs you to pick the actual remedies rather than stacking every one into the letter regardless of the harm done.